Recording a new client as qualified suddenly fails with a `400` at a fleet-maintenance app, although the beta header and credentials are unchanged. The app checked the client against a list file it has held for a long time.

A likely cause is a retired version. Anthropic can retire a version of its zero data retention (ZDR) eligibility list, and marking an end customer with that version's `elst_` ID returns `400`. Match the client against the newest version, then mark them with that version's ID. With the Claude API's Python SDK, replacing both IDs:

```python
client = anthropic.Anthropic()

profile = client.beta.user_profiles.update(
    "uprof_011CZkZCu8hGbp5mYRQgUmz9",
    policy_attestations={
        "efs_edc_20261119": {
            "type": "list",
            "eligibility_list_id": "elst_011CZkZEw1jJdr7oATSiWoB2",
        },
    },
    betas=["platform-efs-attestation-2026-11-05"],
)
```

A `400` can also mean an unpublished ID, a missing beta header, no access to the list, or the `policy` value sent where a list version is required.